`bundle_id` is the keyword argument that names the Bundle when the Anthropic Python SDK detaches a Claude Tag Bundle, a named set of access that Claude uses in Slack. The attachment's `btgt_` ID goes first, as a positional argument:

```python
client = anthropic.Anthropic()

deleted_target = client.beta.organization.claude_tag.bundles.targets.delete(
    "btgt_011CZkZpBv9yQd6wKhAr8MnU1CZkZwPd5fSj8tMxUr3ZcH",
    bundle_id="capp_011CZkZjLP1cWxj5EtMmdgbq",
)

print(deleted_target.bundle_target_id)
```

A response of type `bundle_target_deleted` confirms the deletion of that one Bundle target, and any other attachment still gives Claude the access. The Claude Tag API is a beta for Claude Enterprise organizations only, and changes need the `write:claude_tag` scope.